**When sensible-looking code output is not enough**

A model's answer to a coding task can read as reasonable and still fail to parse, or arrive in the wrong format. An evaluation that only asks "does this response make sense?" misses both problems. Anyone evaluating an AI model that generates code therefore also needs to verify syntax validity and format compliance. The Claude Academy course "Claude with Google Cloud's Vertex AI" calls this kind of verification code-based grading.